To keep district email addresses from being used for personal Claude accounts, the admin of a US K-12 Claude for Teachers organization enables Restrict organization creation. It belongs to the same setup step as linking the identity provider, switching on Require SSO for single sign-on, and choosing either SCIM or just-in-time (JIT) provisioning to create accounts automatically. Email invitations are no longer available after automatic account creation has been switched on.